A projects view with nothing in it can say: "No projects yet. Create your first project to start collaborating with your team." Copy of this kind is called an empty state, and it has three things to cover, summed up as "What this is + Why it's empty + How to start". Both the formula and the projects example come from the ux-copy skill in Anthropic's Design plugin.